**Content scanning: scope and availability**

Content scanning is an organization setting in claude.ai for Claude Enterprise. With it turned on, newly stored plugin versions are scanned, apart from some that claude.ai exempts, and the Plugins API reports the outcome in `content_scan`. A version that was not scanned shows `content_scan: null`; it might, for example, have been stored before scanning was enabled. Organizations that use customer-managed encryption keys or zero data retention are not offered scanning.